What a sandbox's network policy says can be looked at in the file, in the version the gateway made from it, and in what it has become by a later reuse. Anthropic's `openshell-policy` quickstart for Claude Managed Agents on NVIDIA OpenShell checks all three: before creation, after creation and at every reuse. Until the policy is shown to permit only what the signed ceiling (the agent kind's maximum network access) permits, the sandbox gets no worker. Each policy change faces the same check in CI. The quickstart calls this check its proof.